**How to take cost readings when comparing Claude models and effort levels**

This procedure applies when you run an eval across several cells, each a Claude model at one effort level on the Messages API, and want to compare what they cost.

1. **Assume each cell starts with a cold prompt cache.** The cache is per-model, and the top-level effort setting shapes the rendered prompt, so cells cannot be counted on to share cached content. Production will cost less than your readings by the cache rate. Either warm each cell before measuring or annotate the reading as cache-cold.

2. **Hold effort constant inside a measured session.** Changing it midway can invalidate the cache, and that noise then lands in the cost figures for the effort setting under test.

3. **Inspect the harness ledger.** An eval harness may count cache reads and writes differently from the API, which bills on exact token counts from the cache breakpoints. The same run can show materially different costs under the two accountings. Find out how your ledger prices cache reads and writes before you quote any absolute cost.

4. **Record the billing basis next to every cell.** A results table should say whether each figure came from the harness ledger or from API-style pricing.

5. **Lead with ratios.** A ratio between two cells costed on the same basis is more robust than either absolute figure. A statement that one cell costs a given fraction of another is safer to report than a per-run dollar amount drawn from a ledger you have not checked.